**What makes the `ant` CLI pick the Anthropic-managed Google Cloud offering**

The `ant` CLI uses Claude Models on Google Cloud (Anthropic managed) once any one of three settings is present: the project (`--google-cloud-project`), the workspace ID (`--google-cloud-workspace-id`) or the location (`--google-cloud-location`). Two other inputs do not trigger the switch. `GOOGLE_CLOUD_PROJECT` is not enough, the base URL (`--google-cloud-base-url`) is not enough, and setting both of them together is not enough either.